A genealogy app is adding packaged know-how for census sheets, ship manifests, parish registers and scanned PDFs. Its product owner wants one number from the developer: what does each package cost on a request that never touches it?

For Agent Skills on `claude-opus-4-7`, or any other supported model, the figure is roughly 100 tokens per Skill. The always-loaded part is Level 1, the metadata: the `name` and `description` fields from the YAML frontmatter of `SKILL.md`.

```yaml
---
name: pdf-processing
description: Extract text and tables from PDF files, fill forms, merge documents. Use when working with PDF files or when the user mentions PDFs, forms, or document extraction.
---
```

Claude loads these two fields at startup, as part of the system prompt, and matches requests against the `description`. Until a Skill is triggered, its name and description are all that occupy context.